A construction estimator remembers a supplier quote that mentioned galvanized brackets and arrived sometime in spring, but he cannot recall what it was called or where in Kiteworks it was saved.

Search in the Kiteworks MCP Server suits a partial memory like this because it is not limited to names. The plugin, listed in the Claude marketplace, connects AI assistants to a Kiteworks instance through the Model Context Protocol (MCP), and its search feature finds both files and folders by name, path, content or date range. The estimator has lost the name and the path, but two routes remain. He can have the assistant search by content for the brackets, or by a date range covering the spring months.